An operations lead runs a different release of NVIDIA OpenShell than the one his team's starter project was built against. He is rebuilding the sandbox image and wonders whether the two bundled guide files can stay as they are.

They should be swapped. The project is the `managed-agents/self-hosted-sandboxes/openshell-policy` quickstart in Anthropic's claude-quickstarts repository, and the files in its `sandbox/openshell-skills` directory are OpenShell's policy advisor guide as of v0.1.2. They are bundled because OpenShell's supervisor, which installs them at `/etc/openshell/skills/`, cannot deliver them under the 0.1.2 docker driver: the workload runs non-root with no capabilities and cannot be written to. The quickstart's sandbox image copies them to `/etc/openshell/skills/` instead.

The quickstart's instruction is: "Replace them with the same files from the OpenShell release you run." In v0.1.2 those files come from `crates/openshell-supervisor-process/src/skills` in the OpenShell repository.